**`mcpScheduledTaskApprovalLifetimeDays`**

`mcpScheduledTaskApprovalLifetimeDays` is a configuration key in Claude Desktop on third-party (3P). It sets how many days a scheduled task's approvals of connector tools and file deletion last. A scheduled task is a saved prompt that runs in a new session at each scheduled time, so it relies on approvals that last across runs to finish unattended. The key doesn't cover every approval that a task can hold.